**Q: I assumed the Domino Server piece of the Domino Data Lab plugin for Claude is hosted somewhere in the cloud. Is that right?**

No. Domino Server is one of the components included in the Domino Data Lab plugin in the Claude marketplace, and the plugin's listing marks it "Runs on your computer". The place where it runs is the user's own machine. Domino Server ships alongside the plugin's other parts, which include components such as domino-apps and domino-datasets, slash commands such as `/domino-app-init`, and three specialized agents named domino-debug, domino-deploy and domino-setup. Of these, Domino Server is the item that carries the label about running locally.